A game developer plans to leave Claude Code looping on a feature while he is away, though he suspects the feature may be impossible in his codebase. He fears coming back to a loop that never ended and left no explanation.

The Ralph Loop plugin's README covers this under "escape hatches". First, always set `--max-iterations` as a safety net against infinite loops on impossible tasks:

```bash
/ralph-loop "Try to implement feature X" --max-iterations 20
```

Second, say in the prompt what to do if stuck. The README's sample wording is:

```bash
# "After 15 iterations, if not complete:
#  - Document what's blocking progress
#  - List what was attempted
#  - Suggest alternative approaches"
```

In this example the request for a report applies after iteration 15, before the limit of 20 stops the loop.